The operator of a restaurant shift-scheduling agent on Claude Haiku 5.5 wants one row per saved chat: where reasoning first went missing, what kind of change was involved, and how much was lost.

Claude Haiku 5.5 has preserved thinking, meaning the Claude API verifies each replayed `thinking` block against the `system` prompt, `tools` and messages that preceded it. The script `drop_block_probe.py` replays captured conversations in `drop_block` mode, where failing blocks are dropped, and summarizes each conversation:

- `first_break_turn`: the turn of the first break.
- The patterns seen.
- `distinct_dropped_blocks`: how many turns of reasoning the conversation lost, with each block counted once however often it was replayed.

```text
python3 shared/preserved-thinking-migration/drop_block_probe.py captures/ --yes --json probe.json
```

The folder holds one conversation per file. Nothing is sent without `--yes`, and every request in this replay is billed.